**Dealing with a flickering terminal**

The screen flickers as Claude Code's output updates on Ines's laptop, and it distracts her from the game scripts she is debugging. The `/tui` command sets the terminal UI renderer, the component that draws the interface, and relaunches Claude Code into it. She first checks which one is active by giving no argument, then switches:

```
/tui
/tui fullscreen
```

The `fullscreen` value enables the flicker-free alt-screen renderer. Should Ines prefer the earlier look, `/tui default` selects the classic renderer. On Claude Code v2.1.327 or later, `/tui classic` selects it too; on older versions she should use `default`. She can expect a relaunch whenever she sets a renderer.